Chase Adams, Rocket Money's VP of AI Engineering, holds what he calls a counterintuitive belief: "by the time agents are good enough to be good enough, they won't need most of what we are doing now." He told Anthropic that a focused product, where people genuinely care about it being right, involves a lot more complexity in keeping it from going off the rails. A generic harness hides that complexity, he said, which is why the team built Rowan's system the way it did.